**Hi! Silly question maybe, but if a page has a form and a few tabs open, is Claude just guessing from an image where everything is?**

It has more than an image to go on. With the browser use tool (`browser_toolset_20260801`), Claude works with a page through two channels. One is structure: the accessibility tree, elements, forms, and tabs. The other is visual: screenshots and viewport coordinates, meaning positions within the visible area of the page.

Both channels serve the same three activities, which are navigating, reading, and interacting with webpages. The `read_page` member tool, for instance, returns the page's elements as text, while `screenshot` covers the visual side. All of this happens in a browser that your application runs, so your code produces the information Claude receives.